**First time submitting an Agent Skill for company approval, and the reviewer wants an "evaluation suite" from me. What do I hand over?**

As the author, you supply 3–5 representative queries for the Skill. Together they need to cover three situations: queries where the Skill should trigger, queries where it should not, and ambiguous edge cases. For a meeting-notes Skill, that might be a request to format notes, an unrelated question about code, and a vague message that mentions a meeting in passing. Run the suite on the models your organization uses (Haiku, Sonnet, Opus). Skill effectiveness varies by model, so results from one of them don't stand in for the others.